Vault credential values in Claude Managed Agents (beta) are secrets such as OAuth tokens and client secrets. On Claude Platform they are encrypted with Anthropic's key, even when the organization uses customer-managed encryption keys (CMEK). These values are write-only, so the API never returns them in a response.